**Attaching custom labels to a Claude managed agent**

Developers who want to store their own labels on an agent, such as an owning team or a project name, can send free-form string pairs when they create it in Claude Managed Agents (beta, `POST /v1/agents`, beta header value `managed-agents-2026-04-01`). The limits are 512 characters per value, 64 characters per key and 16 pairs in total. The parameter for this is `metadata`, and a request can omit it.

```json
{
  "model": "claude-opus-5-5",
  "name": "report-writer",
  "metadata": {"project": "quarterly-reports"}
}
```